**Q: When is the HTTP body actually read if I use `.with_raw_response`? "Raw" made me think nothing is downloaded until I ask.**

The name is misleading you. In the Anthropic Python SDK, `.with_raw_response` reads the entire body at the moment you make the request. The one exception is a method that streams its result, such as a call with `stream=True`.

The deferred behavior that you describe belongs to `.with_streaming_response`. It leaves the body unread until you call a reading method, such as `.read()`, `.iter_lines()`, or `.parse()`, and it must be opened as a context manager (a `with` block).

So choose by timing: `.with_raw_response` suits reading headers or metadata on an already loaded response, and `.with_streaming_response` lets your code decide when and how the body is consumed.